An engineer at an asset manager is deploying an agent to draft quarterly updates and asks what proof of real research it must have before it starts on numbers. In Anthropic's financial-services repository, the earnings-reviewer plugin's earnings-analysis skill includes a search-and-access checklist that is mandatory before Step 3, Extract Key Metrics.

Claude must have searched for "latest earnings" rather than assuming the quarter from the current date, accessed and read the actual press release, opened the earnings call transcript and verified its date, and confirmed by checking dates that this is the most recent quarter. It must also hold the full financial results, such as revenue, EPS and margins, taken from the actual release, plus pre-earnings consensus estimates with their source date.